**Q: Which key and scope for listing plugin versions?**

The List Plugin Versions endpoint of the Claude Plugins API (`GET /v1/organizations/plugins/{plugin_id}/versions`) accepts two kinds of credential:

- An Admin API key with either the `read:plugins` scope or the `read:org_audit` scope.
- A Compliance Access Key with the `read:compliance_org_data` scope.

One condition applies to the second option: `read:compliance_org_data` is accepted only while the Compliance API is enabled. Whichever credential you pick, the Plugins API is open to Claude Enterprise organizations only, not to Claude Platform (Claude Console) organizations or organizations with HIPAA readiness enabled.